`quickdesign video generate --provider seedance` creates a single Seedance 2.0 R2V (reference-to-video) clip in the QuickDesign CLI from a `--reference-image`. The QuickDesign skill keeps Claude on R2V, not I2V (image-to-video), even when the spoken script runs 15 seconds or less. Its prompt skeleton names `@Image1`, the action and the quoted speech, then adds "No music score. No subtitles or on-screen text."

```bash
quickdesign video generate \
  --provider seedance \
  --reference-image ~/path/to/source.png \
  --aspect-ratio 9:16 --duration 12 --resolution 1080p \
  -o ~/output.mp4 --wait \
  -p '@Image1 in the same setting. <action>. He/She says: "..." No music score. No subtitles or on-screen text. Vertical 9:16 format.'
```